To save time, the infrastructure lead for an esports match-recap generator proposes switching off some identity-provider logging and access policies. His reasoning is that the service now gets Claude API tokens that expire quickly, so a stolen one is nearly worthless.

Half of that holds. Workload Identity Federation issues short-lived Anthropic tokens in exchange for a JWT signed by the team's identity provider, and the short lifetime limits the harm from a leak. Federation is not a complete security solution on its own, though. The authentication is only as strong as the upstream identity provider that signs the JWT.

The recap generator should therefore keep the provider's controls and pair them with federation for defense in depth. The controls to use are the ones the provider already supports: workload identity binding, conditional access and audit logging.